Owning the bucket doesn't make everything in it readable. With the Enterprise Frontier Safeguards beta on Claude Platform on AWS, Anthropic sends prompts, responses, and model reasoning encrypted in its own format, and your staff can't read them. Transcripts and Safety Cases, by contrast, arrive for your people to read. Each stream has its own workspace setting, and your bucket must be chosen in both: **Sealed Safety Data storage** for the encrypted stream, **Safety Case and Transcript storage** for the readable one.